Fatima, a junior backend engineer, opens her team's database and finds the Zoom credentials of every connected user sitting there as readable text. She wonders whether that is acceptable and, if not, what strength of protection to use.

It is not acceptable under the guidance of the zoom-oauth skill in the partner-built Zoom plugin (anthropics/knowledge-work-plugins). The skill says Zoom OAuth token storage must be encrypted and puts the rule bluntly: "NEVER store tokens in plain text". It sets AES-256 as the minimum encryption standard.

Fatima's task is to encrypt the tokens with AES-256 or stronger before they are written, so they are protected at rest. For a worked pattern, the skill links to the token encryption part of its production example for User OAuth with MySQL, at `examples/user-oauth-mysql.md#token-encryption`.